Java 8 is the oldest Java version on which a team can plan to call the Claude API through Anthropic's Java library. An application that still runs on Java 8 therefore needs no upgrade to meet the minimum, and later versions qualify too. This minimum is the requirement of the Anthropic SDK for Java, the `com.anthropic:anthropic-java` artifact installed with Gradle or Maven.